Who decides how long Claude Fable 5.1 thinks? The model makes that choice itself, guided by the `effort` value that the developer supplies. There is no second thinking mode to select, and thinking is always on. Earlier Claude models handle this manually through `budget_tokens`, a mode called extended thinking. The approach used by Claude Fable 5.1, where the model sets the amount and `effort` steers the depth, is named adaptive thinking.